**Briefing: the Convex Backend plugin for Claude**

Convex Backend is a plugin listed on the Claude marketplace, at claude.com/marketplace/plugins/convex-backend. Its maker is Convex, which is also the name of the platform that the plugin targets: the work it helps Claude with is work done on Convex.

The listing describes the plugin as a "Convex backend skill for building reactive, type-safe, production-grade backends." A backend is the server side of an application, as opposed to the interface that users see. The three adjectives, reactive, type-safe and production-grade, are the listing's own characterization of the backends that the skill is meant to help build.

According to the same listing, the plugin helps Claude design six things on Convex:

1. Schemas, which define the structure of an application's data.
2. Server functions.
3. Auth.
4. File storage.
5. Scheduled jobs.
6. Real-time multiplayer features.

The verb in the listing is "design": the claim is that the skill assists Claude in designing these parts of a backend. The scope is also tied to one platform, since the listing presents all six areas as things designed on Convex.